**My Claude Managed Agents session stopped partway through a task and is sitting idle. I gave it a spending limit. How can I tell whether that's the cause?**

Look at the stop reason. A Claude Managed Agents (beta) session that hits its budget cap pauses, goes idle, and reports the stop reason `budget_reached`. The cap is the `max_list_cost` in the `budget` object you passed at creation, and it is compared with the session's running cost at public list rates. Reaching it means that the session issues no new model requests, which is the pause you're seeing if the stop reason matches. Check the units too: the `amount` is in US cents, so `"500"` allows $5 of list cost. A session created with a budget can have that budget changed or removed later.